For crawlers to handle a site properly, the main content should already be in the raw HTML response with no JavaScript needed, and robots.txt should contain no blanket disallow that shuts out search or AI crawlers by accident. The robots.txt file should also reference a sitemap that exists, is up to date and lists real URLs. Every page should carry a single canonical tag aimed at itself, with deliberate consolidation as the exception. Those are passing conditions in the audit checklist of the seo-ai-visibility skill, from Anthropic's Small Business plugin.